A ski resort's guest assistant shows Claude Opus 5.5 a trail map image from a fixed web address. The resort redraws that image whenever a run opens or closes, and conversations that span an update sometimes fail with a 400 error although the app resent the same messages.

For files sent by URL, the Claude API compares the fetched bytes. New content at an old address is therefore a change to an earlier message. On models with preserved thinking, including Claude Opus 5.5, such a change can invalidate the thinking after it and make the request fail the prefix check.

When the content behind a URL can change, the file should be sent as a `file_id` or as base64, starting with the conversation's first request. The app then resends that same version each time, and adds a newer map in a new message at the end.